A geology lab is building an agent that loads rock-sample measurements into a database and runs scripts over them. The graduate student in charge set aside a day to install an interpreter, a database and basic shell utilities, expecting a bare machine.

Much of that may be unnecessary. Cloud sandboxes in Claude Managed Agents (beta), the isolated Linux containers that sessions get from a `type: cloud` environment, already include common language runtimes, databases and command-line tools. The Cloud sandbox reference gives the full list, so the student checks it before installing anything.

For software that is missing, the environment's `packages` field installs it before the agent uses the sandbox. If the environment uses `limited` networking, specifying `packages` also requires `allow_package_managers` set to `true` in `networking`, or the API rejects the request with a 400 error.